**Q: I'm new to collapsing multi-agent apps. In the single-agent-loop-kit support-desk example, I'm guessing the router is the agent that survives and becomes the one loop. Is that right?**

A: Yes. The single loop plan from the example's `as-tool` run, audited 2026-10-09, gave the router the verdict `main`, which marks it as the agent that becomes the single loop. The plan gives two reasons in one sentence: the router routes every request, and it already writes the final reply. As evidence it cites `app/orchestrator.py:65-92` and `router.md:25`, and it rates its confidence as high. The router is the only one of the app's seven agents to receive `main`.